An Income Statement, a Balance Sheet and a Cash Flow Statement together form the 3-statement financial model that one command in Claude for Financial Services asks Claude to populate. Claude for Financial Services is Anthropic's repository of reference agents, skills and data connectors for financial-services workflows. The command that covers these three statements is `3-statement-model`, defined in the repository's financial-analysis vertical plugin.